How much extra software does a cluster need before its pods can prove who they are? The operator of a travel-itinerary builder on Azure Kubernetes Service (AKS) had budgeted a day for installing components. For Entra Workload Identity, the Azure feature behind the Entra-mediated path of Workload Identity Federation (WIF) to the Claude API, cluster preparation is one command with two flags:

```bash
az aks update \
  --resource-group <RESOURCE_GROUP> \
  --name <CLUSTER_NAME> \
  --enable-oidc-issuer \
  --enable-workload-identity
```

Turning on workload identity also installs `azure-workload-identity`, the mutating webhook that injects identity variables such as `AZURE_CLIENT_ID` into labeled pods. A manual deployment of the webhook is only for clusters that are not AKS. After the update, the operator should capture the cluster's OpenID Connect (OIDC) issuer URL, since the federated credential created in a later step requires it.